Failing requests through a gateway after Claude Desktop v18.57950.1 (2026-12-08) could come from a new beta value: a gateway that rejected it with any error besides 400 or 422 caused the failure. The value came with tool search, which loads connector tools only at the point Claude needs them and which became the default on most gateways in third-party (3P) deployments. An administrator can opt out by assigning `false` to `toolSearchEnabled`.